**Calling off a Claude message batch from Rust**

Sometimes a batch is no longer wanted after submission, for instance when it was built from the wrong prompts. The Message Batches API lets a program cancel it, and the Claude API Rust SDK needs the batch ID to identify which one. Pass `&batch.id` to the `cancel` method on the batches handle.

```rust
let batches = client.messages().batches();
let batch = batches.create(requests).await?;

// The batch is no longer needed:
batches.cancel(&batch.id).await?;
```